**We spin up workspaces often on Claude Platform on AWS, and I'd rather not edit the KMS key policy each time. To open the key to all of them, do I drop the whole `Condition` block?**

Drop only half of it. For a customer-managed encryption key (CMEK) usable by every workspace in the AWS account, delete the `StringEquals` entry from the `AllowClaudePlatformOnAWSCrypto` statement and keep `ArnLike`:

```json
"Condition": {
  "ArnLike": {
    "aws:SourceArn": "arn:aws:aws-external-anthropic:*:<AWS_ACCOUNT_ID>:workspace/*"
  }
}
```

`ArnLike` stays because all organizations share the service principal, and it limits access to workspaces in your account. The sample policy takes the narrower option: its `StringEquals` on `kms:EncryptionContext:anthropic:compartment_uuid` lists compartment IDs, so only those workspaces can encrypt and decrypt.